A developer at a bicycle retailer has been asked to put a chat window in front of customers that can answer questions from the shop's own manuals and help documents. She would rather start from working code than from an empty folder.

The Claude Customer Support Agent fits that goal. It is a quickstart, meaning a starter project meant to be built upon and customized, kept in the `customer-support-agent` directory of Anthropic's GitHub repository anthropics/claude-quickstarts. Its README describes it as an advanced, fully customizable customer support chat interface powered by Claude. For knowledge retrieval it relies on Amazon Bedrock Knowledge Bases, so the retailer's documents would be indexed in a Bedrock knowledge base that the app draws on during conversations. She can clone anthropics/claude-quickstarts, open `customer-support-agent`, and adapt the project to the shop.